Lumen is Ory Corp's semantic code search plugin for Claude, and its marketplace listing says that it works locally. The description ends with the words "no cloud, no npm." By that account, the plugin indexes code, embeds it with Ollama or LM Studio and offers search to Claude without a cloud service and without npm.